Wait, log out, dismiss: each action matches one moment of signing up for Claude Platform on AWS. Waiting applies while AWS provisions the account, a matter of a few minutes marked by an unmoving **Sign-up in progress** banner that lacks a progress bar. Clicking **Log out and continue** signs you in under the email address you entered and answers the "Signed in as a different account" page after the setup link. Dismissing suits a brief "Not found" message during the sign-in redirect.